After a suspected break-in, a catering company's engineer has shut down the containers that carried Claude's calls to the internal menu and booking tools. The application is still sending requests that list those tool servers, and some running agents still have them attached.

This is the second step of breach response for MCP tunnels on Claude Platform (research preview): detach the upstream MCP servers, the MCP (Model Context Protocol) servers behind the tunnel. There are two places to do it. Remove those servers from any Managed Agent sessions that use them. Then change the application so that it stops passing their URLs in the `mcp_servers` block of Messages API requests. The caterer uses both, so it does both. Detaching comes after stopping the tunnel stack and before archiving the tunnel.